A backend developer at a furniture retailer has been writing regular expressions to pull order numbers out of chat messages and guess which function to run. Every new phrasing breaks them.

Tool use in the Claude API moves that job to the model. The Claude Cookbook customer service agent recipe (Python, published April 3, 2024, with `claude-opus-5-5` set as the model in its code) describes each function as a tool with an input schema:

```python
{
    "name": "cancel_order",
    "description": "Cancels an order based on the provided order ID. Returns a confirmation message if the cancellation is successful.",
    "input_schema": {
        "type": "object",
        "properties": {
            "order_id": {
                "type": "string",
                "description": "The unique identifier for the order to be cancelled.",
            }
        },
        "required": ["order_id"],
    },
}
```

In the recipe's sample run, the message "Please cancel order O1 for me." led Claude to pick `cancel_order` among three available tools. It filled the required `order_id` from the sentence, producing the input `{"order_id": "O1"}`. The developer's own code then runs the cancellation.